Working out a Quora Ads campaign's objectives, ad-set structure, budgets and measurement can be done as a planning step in which nothing gets created. The Quora Ads Optimizer plugin, made by Automations.app and available in the Claude marketplace, assigns that step to the skill named `quora-ads-campaign-plan`.